The Claude Console analytics dashboard for Claude Code is located at platform.claude.com/claude-code. It serves API customers who use the Claude Console, and it shows usage metrics, spend tracking, and team insights. Five roles can open it: Developer, Billing, Admin, Owner, and Primary Owner. Team and Enterprise plans have a separate dashboard at claude.ai/analytics/claude-code.